A small team is rewriting its Ruby commit message helper in Rust. The old version walked through the pieces of Claude's answer and printed the ones containing words, and the developer is about to recreate that loop.

The Anthropic Rust SDK offers a shorter route. The message returned by Claude's Messages API has a `text()` method that gives the text reply directly:

```rust
let message = client.messages().create(params).await?;
println!("{}", message.text());
```

The Claude API quickstarts for Java, PHP and Ruby take a different approach: they loop over the reply's content blocks and pick out the text blocks. Java calls `block.text().ifPresent(...)`, PHP tests `$block instanceof TextBlock`, and Ruby filters by class, as the team's earlier tool did:

```ruby
message.content.each do |block|
  puts block.text if block.is_a?(Anthropic::Models::TextBlock)
end
```